Writing a runbook for a construction firm's site-diary summarizer, a developer needs to state which Claude API login is used when a machine has several configured. The production container has keyless sign-in variables, but someone also set `ANTHROPIC_PROFILE`.

The Anthropic SDK checks five tiers in order, and the first source that yields a credential wins:

1. Constructor arguments
2. `ANTHROPIC_API_KEY` / `ANTHROPIC_AUTH_TOKEN`
3. An explicit `ANTHROPIC_PROFILE`
4. The federation environment variables
5. The implicit active profile

The keyless variables, such as `ANTHROPIC_FEDERATION_RULE_ID` and `ANTHROPIC_IDENTITY_TOKEN_FILE`, belong to Workload Identity Federation, which exchanges an identity provider's JWT for a short-lived Anthropic token. They are tier four. If the explicit profile yields a credential, it beats them, and only the implicit active profile ranks lower. The CLI command `ant auth status` reports which source won in that container.